**Deciding which shell commands the agent may use**

A platform engineer named Tomás is reviewing a coding agent before his team tries it. He wants to drop one shell command that the team has no use for and permit another. The agent is the Autonomous Coding Agent Demo from Anthropic's claude-quickstarts repository.

The demo keeps a bash allowlist, meaning a list of the only commands the agent is permitted to run. A security hook blocks anything outside it. The list is `ALLOWED_COMMANDS` in `security.py`, and Tomás changes what the agent can run by editing that file to add or remove commands.

The README lists the permitted commands as `ls`, `cat`, `head`, `tail`, `wc` and `grep` for file inspection, `npm` and `node` for Node.js, `git` for version control, and `ps`, `lsof`, `sleep` and `pkill` (dev processes only) for process management.